**Too close to the app to see the gaps**

After two years on a school's attendance app, Mei-Ling finds her prompt for absence messages perfectly obvious. Yet the replies Claude returns through Claude Platform keep missing the mark, and she can't tell what she left out.

A simple exercise exposes the gaps. She pictures handing the prompt to a colleague who has never seen the app and must write the message from the prompt alone. If that colleague would be confused, Claude will be too.

She lists what they would ask, then answers each question in the part of the prompt where it belongs. "Who reads this, and is it an email?" goes in the context. "How long, and is a list allowed?" goes in the output format. "What should I leave out?" goes in the constraints.